To react when someone enters or exits an embedded Zoom meeting in Component View (the flexible, embeddable view of the Zoom Meeting SDK for Web), a web app listens for `user-added` and `user-removed`. Connection state is tracked through a third event, `connection-change`, read from `payload.state`. All three appear in the Zoom plugin's web reference in Anthropic's knowledge-work-plugins repository, and each is registered on the client made by `ZoomMtgEmbedded.createClient()` through the method `client.on`.

```javascript
client.on('user-added', (payload) => {
  console.log('User joined:', payload);
});

client.on('user-removed', (payload) => {
  console.log('User left:', payload);
});
```